**Q: Does a pull request have to be mostly written by Claude to count under "PRs with Claude Code"? I'd been telling my team it needs a majority of the lines.**

The bar is much lower than that. In the Claude Code analytics dashboard for Claude for Teams and Claude for Enterprise plans, "PRs with Claude Code" counts merged pull requests that contain at least one line of code written with Claude Code. A single such line is enough, and the pull request must be merged. The metric appears on two cards: one gives the count, and the other gives the share of all merged PRs. It draws on the GitHub-based contribution metrics, which are in public beta on those plans.